Disabling or revoking a customer-managed key (CMEK) has no pausing effect on retention periods for a Claude Platform workspace. They keep running for the whole time the key is off, up to the point when you re-enable it or restore Anthropic's access. A CMEK is an encryption key held in your AWS KMS, Google Cloud KMS, or Azure Key Vault, with access granted through Enterprise Frontier Safeguards (in beta) or Enterprise Data Controls.